Scores and costs move between eval runs even when nothing in a Claude app has changed, so a small difference may mean nothing. Rerunning the untouched configuration ahead of round 1 puts a figure on that movement, and the figure is the noise bar. Generated artifacts bring a second kind of randomness: an index or wiki can differ from build to build. Rebuilding it with no edits, the no-change rebuild control, captures that variance and has to precede any verdict on an edit.